A reviewer with a background in defensive programming reads a pull request to the Anthropic SDK for Ruby and is tempted to ask why a server reply is used without first confirming its shape. `REVIEW.md` in anthropics/anthropic-sdk-ruby tells him to hold that comment. Reviewers do not report a missing runtime check of an API response, a missing runtime type check of input the caller's types cover, or missing client-side validation. They also do not suggest one as an idiom or for robustness.

Two exceptions remain. One is a value that decides a security or permission question. The other is reading into an error body that may not be an object, where that read would otherwise throw, though the fields it reads still pass through as-is. The reply in this pull request fits neither exception, so he leaves it alone.